The connection ID in Claude Platform Linked billing (beta) identifies a connection, the record that ties one customer's Claude organization to one of your user profiles. You receive it at the time you link the customer: the code exchange returns the connection ID together with the customer's OAuth tokens.